`/architecture-analyze` is a slash command in the Opsera DevSecOps plugin, which is listed in the Claude plugin marketplace. Running it performs a risk-focused review of a system's design:

```
/architecture-analyze
```

According to the plugin's listing, the architecture analysis examines auth routes and failure modes, and it generates quantified architecture diagrams of the system.